**Reading `commit` attribution from returned settings after an upgrade**

Code that accesses `attribution.commit` directly on settings returned by the Claude Agent SDK for TypeScript has to rule out a boolean first once it moves to release 0.3.281 or later. A `typeof` check does the narrowing:

```ts
const { attribution } = settings
const commit = typeof attribution === 'object' ? attribution.commit : undefined
```

The cause is that 0.3.281 redefined the `attribution` field on the `Settings` type as the union `boolean | {...}`.